Chats, projects and files are out of reach for a Console Admin API key (`sk-ant-admin01-...`), whose Compliance API access stops at the Activity Feed and Safety Cases. The same limit applies to users, organization metadata, organization settings, and sessions from apps such as Claude Code and Cowork. Reading any of that data calls for a key type that is issued only to organizations in a Claude Enterprise tenant: the Compliance Access Key, which has the form `sk-ant-api01-...`.